**Q: We rolled out Claude Code and Cowork. I figured analytics chat wouldn't cover those products. Am I right?**

No, both are covered. Analytics chat, the Enterprise plan feature for asking Claude about your organization's usage, answers questions about Claude Code and Claude Cowork. Examples include "Show me Claude Code adoption," "What percentage of our users are using Claude Code?", "Show me Cowork adoption," and "Which connectors are Cowork users using?"

It also reports on connectors and skills across the organization: ask "Which connectors are being used?" or "Which skills are being used most?" Analytics chat can report on connector usage, but you can't use connectors inside it. Access requires the same permissions as the rest of the analytics dashboard.